Kwame, a Python developer at a publisher, needs one small function: give it a passage and its parent document, and get back the passage with a Claude-written locating note on top, ready for his search index.

This is contextual retrieval, and Claude Academy's "Claude with Amazon Bedrock" course implements it as `add_context`. Here `add_user_message` and `chat` are the example's own helper functions.

```python
def add_context(text_chunk, source_text):
    prompt = f"""
    Write a short and succinct snippet of text to situate this chunk within the 
    overall source document for the purposes of improving search retrieval of the chunk.
    
    Here is the original source document:
    <document>
    {source_text}
    </document>
    
    Here is the chunk we want to situate within the whole document:
    <chunk>
    {text_chunk}
    </chunk>
    
    Answer only with the succinct context and nothing else.
    """
    
    messages = []
    add_user_message(messages, prompt)
    result = chat(messages)
    
    return result["text"] + "\n" + text_chunk
```

The function fills the prompt with both texts and sends it to Claude. The return line puts the generated context first, then a newline, then the original chunk.